The sandbox is the outer limit of what Anthropic secures in a self-hosted Claude Managed Agents (beta) environment. Anthropic protects the parts it runs, namely session and work queue integrity, multitenant isolation, and agent-context minimization. It places no barriers between tools inside your sandbox. Whether and how one tool execution is isolated from the next is entirely your responsibility. Tools run with your process's permissions, so apply least privilege to the process user and mount only the directories the tools require.